Tomás, a freelance developer, once received code built on a guess about how empty shopping carts should behave, and he had to redo it. He wants a workflow that asks him first. The `/feature-dev` command in the Feature Development Plugin (anthropics/claude-plugins-official) addresses this in its principle on clarifying questions.

The command tells Claude to identify all ambiguities, edge cases and underspecified behaviors, and to "Ask specific, concrete questions rather than making assumptions." It also fixes the timing. The questions come early, after Claude understands the codebase and before it designs the architecture. Claude is then told to wait for the user's answers before proceeding with implementation. For Tomás, an open point like the empty cart is the kind of edge case the command tells Claude to raise with him.